**Which model writes the summary in Claude API compaction? I'd like to run it on a different model from the main chat.**

That depends on the type. Threshold compaction always writes its summary with the model named in the request. An on-demand compaction request (beta `compact-2026-09-04`) can name another supported model.

One condition applies if your chat runs on a model with preserved thinking, such as Claude Fable 5.2, where thinking blocks are checked against the conversation that produced them. The thinking in turns you keep stays valid only if every compaction request since that thinking was produced ran on a model with preserved thinking. A single compaction on a model without it breaks that condition, so check the summarizer model before you choose it.